**Five invite actor types in Anthropic's beta organization API**

Five alternative types can stand for an invite actor in Anthropic's beta organization API, whose Invites endpoints handle invitations to join an organization. They include the three types listed below, plus two further ones. A single union type, that is, a type whose value may be any one of its members, groups all five under the name `BetaOrganizationInviteActor`.

```
BetaOrganizationInviteUserActor
BetaOrganizationInviteServiceAccountActor
BetaOrganizationInviteAdminAPIKeyActor
```